**Q: Patent attorney here. I take it the obviousness step in claude-for-legal's invention-intake skill stops short of a § 103 conclusion?**

Yes. Screen 2 of `/ip-legal:invention-intake`, the obviousness flags screen in Anthropic's ip-legal plugin, asks whether a person of ordinary skill in the art (POSA) would have arrived at the combination based on what is known. The skill describes this as a screen and not a § 103 analysis. Claude is instructed to flag issues for further investigation and never to conclude either obviousness or non-obviousness. This matches the skill's overall position that it is a first-pass screen by a non-specialist rather than a patentability opinion.